# Four ways the claude-for-msft-365-install plugin configures the Claude Office add-in

Anthropic's claude-for-msft-365-install plugin, from the anthropics/financial-services repository, offers administrators a guided wizard, two single-purpose commands that cover parts of the same ground, and two routes to per-user configuration. They compare as follows.

| Approach | Command | Result |
|---|---|---|
| Guided wizard | `/claude-for-msft-365-install:setup` | Cloud resources provisioned, admin consent handled, manifest written |
| Single pieces | `/claude-for-msft-365-install:manifest` and `/claude-for-msft-365-install:consent` | The customized manifest XML, and the Azure admin consent URL |
| User attributes | `/claude-for-msft-365-install:update-user-attrs` | Per-user config written through Microsoft Graph extension attributes |
| Hosted endpoint | `/claude-for-msft-365-install:bootstrap` | A bootstrap endpoint that the add-in is pointed at |

**Wizard compared with single commands.** The `setup` command is interactive and covers provisioning, consent and the manifest in one run. The `manifest` command is narrower, since it generates the customized add-in manifest XML. The `consent` command is narrow too: its output is the Azure admin consent URL for the add-in's app registration.

**Attributes compared with a bootstrap endpoint.** Both deal with configuration for individual users, by different means. The `update-user-attrs` command writes the per-user config via Microsoft Graph extension attributes. A bootstrap endpoint is something the administrator hosts. It is the route for per-user MCP servers, skills, or dynamic config, and the add-in has to be pointed at it. The `bootstrap` command builds that endpoint.